# Choosing where to govern Claude Code models

An administrator who wants to control which models developers use in Claude Code has two routes. The right one depends on the plan and on how members sign in.

**Use the organization's admin settings** if you are on a Claude Enterprise plan and members sign in through claude.ai or the Anthropic API. Nothing has to be deployed to devices. Three controls are available:

- Organization model restrictions disable individual models, and they are enforced server-side.
- The organization default model sets the model that new sessions start on.
- Organization effort limits cap effort levels per role.

**Use managed settings** if sessions run on Amazon Bedrock, Google Cloud's Agent Platform, Microsoft Foundry, or Claude Platform on AWS. None of the three admin controls reach those sessions. Managed settings are organization policy that takes precedence over a developer's local configuration, and each control has a counterpart there.

| Goal | Enterprise admin settings | Managed settings key |
| :- | :- | :- |
| Limit the selectable models | Organization model restrictions | `availableModels` |
| Choose the starting model | Organization default model | `model` |
| Cap effort | Organization effort limits | `maxEffortLevel` |

**Decide whether you need a default or a restriction.** The organization default model only determines where a session begins, and members can still switch to another model. If you want them brought back to your default, turn on the override that the default model setting offers. If the aim is to keep a model out of reach, a default is the wrong tool, and organization model restrictions are the control that limits what members can pick.